**One wrong capital letter can silence a Claude Code hook**

A hook meant for the `Bash` tool won't run if its configuration spells the name as `bash`, because Claude Code treats uppercase and lowercase letters as different when comparing a hook's pattern with a tool name. For a hook that is configured but never executes, compare the pattern with the tool's name character by character. The setting to inspect is the hook's `matcher`, which is case-sensitive.